The Claude Sonnet 5.6 migration for Messages API code that ran without thinking has four steps. Send `thinking: {"type": "adaptive"}` or omit the field, start at `low` effort, raise `max_tokens` (`maxTokens` in Java and PHP, `MaxTokens` in C# and Go), and handle thinking blocks in responses. In Python, before on Claude Sonnet 5:

```python
client.messages.create(
    model="claude-sonnet-5",
    max_tokens=4096,
    thinking={"type": "disabled"},
    output_config={"effort": "high"},
    messages=[{"role": "user", "content": "..."}],
)
```

After on Claude Sonnet 5.6:

```python
client.messages.create(
    model="claude-sonnet-5-6",
    max_tokens=20000,
    thinking={"type": "adaptive"},
    output_config={"effort": "low"},
    messages=[{"role": "user", "content": "..."}],
)
```